**The `name` field in `SKILL.md`**

`name` is a field in the frontmatter of a `SKILL.md` file, the block between `---` lines at the top. It gives the Agent Skill a short identifier, and its value must match the name of the folder that holds the file. A skill stored at `.agents/skills/roll-dice/SKILL.md` lives in a folder called `roll-dice`, so its frontmatter includes this line:

```yaml
name: roll-dice
```